The head of a four-person contracts team wants reviews that reflect what the team really accepts in negotiations and who must approve large deals. He can spare a quarter of an hour and wonders whether that covers it.

The 15-minute full setup of the commercial-legal plugin, from Anthropic's claude-for-legal repository, is the path for this. Beyond what the 2-minute quick setup collects, the cold-start-interview preamble says the full version adds:

- the team's real playbook positions on LoL (limitation of liability), indemnity, DPA (data processing terms), term and governing law, calibrated to its side, sales or purchasing
- its one-thing deal-breaker
- a full escalation matrix with dollar thresholds and automatic escalations
- house style and the renewal-alerts destination
- the positions extracted from signed agreements

He gets it by picking full when `/commercial-legal:cold-start-interview` asks "Quick or full?"